# Questions about timing a Claude Code rollout from the Enterprise Admin Console

**Our connection is Microsoft Foundry. From which version does Claude Code sign developers in?**
In-app Entra ID sign-in, shown on the **Connection** page as **Foundry** with **Interactive sign-in**, works from Claude Code 2.1.345, unless the sign-in flow is `broker` and browser sign-in hasn't been allowed. Before that version, developers bring their own Azure credentials. A Microsoft Foundry key is an alternative only if **Azure AI Foundry base URL** is empty.

**We are allowing browser sign-in in place of the broker. When do we finish?**
Complete the setup now, except for the final step, **Turn on both switches**. That step waits until you turn on sign-in from Claude Code. If developers can already sign in from Claude Code, take the step after you tell them.

**Where does our OpenTelemetry export go, and is anything needed first?**
Fill in **OTLP endpoint** and the other OTLP fields on the **Telemetry & updates** page. They take over from `CLAUDE_CODE_ENABLE_TELEMETRY` and the `OTEL_` variables. When the collector requires a token and some sessions don't use your connection, set an **OTLP headers helper script** before removing the variables.

**We are keeping some managed settings on computers beside the console. Can the telemetry variables go now?**
Leave them until each computer runs Claude Code 2.1.331, or 2.1.336 on a computer that uses `allowedAdminConsoleOrgUUIDs`. Older versions send telemetry only to the destination that these variables name.